**Updating a file-editing bot built on Claude Sonnet 4**

A documentation bot for an open source project opens Markdown files, fixes stale examples, and runs small scripts to check them. It was built on Claude Sonnet 4, and its handler has a branch for the `undo_edit` command. The maintainer wants to move it to Claude Sonnet 5.6.

The file editing relies on the text editor tool, and Claude Sonnet 5.6 accepts only the `text_editor_20250728` version of it. Code migrating from Claude Sonnet 4 makes these updates:

* Use the `text_editor_20250728` tool version.
* Name the tool `str_replace_based_edit_tool`.
* Remove any code for the `undo_edit` command.

Because this bot also runs scripts through code execution, the maintainer upgrades that tool to `code_execution_20260521` too. A bot with no code execution skips that step. The same updates cover earlier Sonnet models, such as Claude Sonnet 3.7.